**Plugin skills under the `strictPluginOnlyCustomization` lock**

A plugin skill in Claude Code keeps the hooks declared in its frontmatter even when an administrator has locked hooks to plugins and managed settings with `strictPluginOnlyCustomization`. That makes a plugin the fix for a skill whose hooks the lock removes. Move the skill into a plugin, list the plugin in a marketplace, and install it from that marketplace. Claude Code may refuse the marketplace with the message `is blocked by enterprise policy`. In that case, ask your administrator to allow the marketplace.